**Setup code in the Claude Cookbook vision best-practices notebook**

The Claude Cookbook notebook "Best practices for using vision with Claude" (May 8, 2024) begins by installing two Python packages, `anthropic` and `IPython`. It then imports `base64` for encoding image files, the `Anthropic` client class from the Anthropic Python SDK, and `Image` from `IPython.display` for showing pictures in the notebook. Finally it creates a client and stores the model ID in a constant.

```python
%pip install anthropic IPython

import base64
from anthropic import Anthropic
from IPython.display import Image

client = Anthropic()
MODEL_NAME = "claude-opus-5-5"
```